A release manager has two helper agents. She wants the main agent to hold until the tests finish, but she never wants it held up by the slow changelog writer.

The Claude Agent SDK gives her one lever for each. To have Claude wait for a subagent, she asks in the prompt, with wording such as "run the test-runner agent and wait for it". To keep an agent running as a non-blocking background task, she sets `background` to `true` in its `AgentDefinition`. In TypeScript:

```typescript
import { query } from "@anthropic-ai/claude-agent-sdk";

for await (const message of query({
  prompt: "Start the changelog-writer agent, then run the test-runner agent and wait for it",
  options: {
    agents: {
      "test-runner": { description: "Runs tests.", prompt: "Run the tests." },
      "changelog-writer": {
        description: "Drafts changelogs.",
        prompt: "Draft the changelog.",
        background: true
      }
    }
  }
})) {
  if ("result" in message) console.log(message.result);
}
```